**Briefing: monitoring an app with the Expo connector**

The Expo connector, available from the Claude marketplace through "Add to Claude", is meant for developing, verifying, deploying and monitoring mobile apps and the software around them with Expo. This briefing covers monitoring, which two of its features serve.

**Observability.** This feature queries five kinds of data with Expo Observe: errors, metrics, traces, sessions and events. It also reads Sentry issues. Ten tools carry the `observe_` prefix, and their names fall into groups:

- Errors: `observe_errors`, `observe_error_breakdown`, `observe_error_occurrences`
- Events: `observe_events`, `observe_event_names`
- Metrics: `observe_metrics`, `observe_metrics_summary`
- Others: `observe_routes`, `observe_session`, `observe_span_names`

**Store feedback.** This feature deals with what comes back from users and testers. The agent can read reviews on the App Store and Google Play and reply to them. It can also read crashes and TestFlight feedback. The tools with the `appstore_` prefix are `appstore_reviews`, `appstore_reply_review` and `appstore_delete_review_response`.

**How the two differ.** The marketplace listing describes observability only with verbs of retrieval: query for Expo Observe data, read for Sentry issues. Store feedback includes an action that writes, since the agent can reply to reviews, and one of its tools is named for deleting a review response. Crashes and TestFlight feedback are described as things the agent reads.